Adding or removing layers, columns and groups in a Resolume Arena composition can be done by asking an AI assistant in natural language. The same goes for loading sources and for applying or removing effects. These operations for building and managing compositions are offered by the Resolume Arena MCP Server, a plugin listed in the Claude marketplace on claude.com that works with Arena 7.26 and newer.